A teacher preparing a classroom demonstration needs her Mac to let an agent see the screen and move the pointer, and she does not know which settings control that.

For the computer-use-best-practices quickstart in Anthropic's anthropics/claude-quickstarts repository, the terminal needs two macOS permissions under System Settings → Privacy & Security: Screen Recording for screenshots, and Accessibility for mouse and keyboard control. After granting them, she must fully quit and reopen the terminal so macOS picks up the change. The agent's preflight opens these panes on the first run, and two commands jump there directly:

```bash
open "x-apple.systempreferences:com.apple.preference.security?Privacy_ScreenCapture"
open "x-apple.systempreferences:com.apple.preference.security?Privacy_Accessibility"
```

The README advises running the agent inside a disposable macOS VM.